A developer at an architecture studio is writing parsers to pull classification tags out of slide decks, budgets and contracts before colleagues hand them to Claude. On Claude Enterprise, that work is already done by the beta file checks in Inference hooks, the feature that holds uploads until your AI security server answers allow or deny.

Anthropic reads Microsoft Purview Information Protection labels from four kinds of file: Word, Excel, PowerPoint, and PDF. The read uses the file's own bytes and happens on Anthropic's side, so it works the same whether the **Send file content** switch is on or off. The studio can turn on **Check files**, leave content sending at its default of off, and have its server look at `file.sensitivity_labels.type` in each file frame, the message sent for a covered upload. Images and text files are outside the label read.